# How to arrange, rename, and recover sessions in the Claude Desktop Code tab

Each conversation in the Code tab of Claude Desktop is a session, and the sidebar lists them. The controls for arranging that list depend on your layout. If a new session shows the environment above the prompt box instead of under it, you have the earlier layout.

**Arrange the list**

- Current layout: hover over a heading in the session list until the **Group and sort** icon appears, then click it.
- Earlier layout: click the **Filter** icon, which is visible without hovering, and use **Group by** or **Sort by**.

**Give a session a clearer name**

Open the session and click its title in the title bar.

**Show archived sessions**

- Current layout: from **Group and sort**, select **View all**, then open the **Archived** tab. No such tab? Open the **Active** menu and choose **Archived**.
- Earlier layout: from **Filter**, select **Status**, then **Archived**.

**Recover uncommitted work from an archived session**

These steps matter for a session that ran in a Git worktree (an isolated copy of the project) and was archived with uncommitted changes. The worktree stays on disk with its changes unless you discarded them with **Archive anyway**, or the only changes were untracked files and a pull request that Claude opened in the session merged.

1. Show your archived sessions as described above.
2. Open the session.
3. Select **Unarchive**.

For a local session, do this in time. About 30 days after the archive date or the date you last opened the session, whichever is later, Desktop removes the worktree together with its changes.